**Q: I need fast mode and I'm pinned to Claude Opus 4.7. Options?**

You have to choose between the model and the speed. Anthropic removed fast mode for Claude Opus 4.7 on July 24, 2026, and from then on a request to `claude-opus-4-7` with `speed: "fast"` returned an error. To keep fast mode, migrate to Claude Opus 5 or Claude Opus 4.8. To keep Claude Opus 4.7, take `speed: "fast"` out of the request, because the model remained available at standard speed.

Don't count on a silent downgrade. Claude Opus 4.6 falls back to standard speed when it receives `speed: "fast"`, but Claude Opus 4.7 does not do that and fails the request instead.